# Worked example: moving six Claude Design projects together

Dana owns six projects in standalone Claude Design and wants them in Claude, as artifacts, before the standalone site closes on December 14, 2026. She is on a Pro plan and also belongs to her employer's Claude organization.

She opens the Artifacts page in Claude on the web and first checks that the right organization is selected. The "Claude Design lives here now" banner has a "Move" button, and she clicks it; "Move your projects" above the list would do the same job. Had neither appeared, she would have opened the Claude Design menu from the "…" button on the Design tile (or at the top right of the page when no tile exists) and picked "Move from standalone…" or "Move." Like most people, she gets a list of her own projects, templates, and design systems, and she selects all six.

Four move. Two stay in the standalone version and appear under "Can move without some files."

The first contains a 40 MB file, over the 32 MB limit per file. Dana wants it, so she opens the project in the standalone version, downloads a copy, and shrinks the file before moving. Fixing files requires a paid plan, which she has.

The second project is too large, and its list shows uploads-folder files marked "Duplicate." Each is an exact copy of a file that does move, so she checks that only this project is selected and clicks "Move without those files." Those files can never be moved afterward. They remain in the read-only standalone copy, come along in a .zip download taken before the closure, and are named under "Left out" in the moved project's "Move report."